A consultant belongs to two teams' workspaces and is about to connect Claude to one of them. She has two questions: where will the results end up, and what will Claude be able to reach?

The Claude marketplace listing for the Type plugin answers both. Type is a shared workspace for teams, and work done through the plugin stays organized in Spaces and Channels, where the team can find it and build on it. Access depends on two things: the Type organization that the user selects during sign-in, and that user's existing permissions. The consultant therefore picks the organization she means to work in when she signs in, and the permissions she already holds there set the scope of access.